A failed work item is not retried in the `openshell/` self-hosted sandbox demo of anthropics/claude-quickstarts. If `on-work.sh` ends with a non-zero exit on a session's work item, the agent's tool call goes unanswered. Recovery means correcting the problem that the script logged and starting a new session. The symptom shows when a `user.message` is sent to the stuck session: the reply is a 400, `waiting on responses to events [...]`, from `ant beta:sessions:events send`.